While reviewing a colleague's pull request for a warehouse team's Zoom App, Dmitri notices that the code opens the permission popup first and only afterward attaches the handler for the user's answer. He wants a reference to point to in his comment.

The Zoom plugin's In-Client OAuth example, in the zoom-apps-sdk skill of Anthropic's knowledge-work-plugins repository, uses the opposite order and says so in a comment:

```javascript
// Set up authorization listener BEFORE calling authorize
zoomSdk.addEventListener('onAuthorized', async (event) => {
  const { code, state } = event;

  const response = await fetch('/api/auth/token', {
    method: 'POST',
    headers: { 'Content-Type': 'application/json' },
    body: JSON.stringify({ code, state })
  });
});
```

`onAuthorized` is the event that fires when the user clicks "Allow" in Zoom's popup. The listener reads `code` and `state` from that event and posts them as JSON to the backend's token endpoint. Only after registering it does the example call `zoomSdk.authorize({ codeChallenge, state })`.